A research nurse is listing what volunteers stand to gain from a trial. His list starts with the stipend for their time and the extra medical attention they receive along the way.

Neither item belongs there, according to Section 2.3.2 Known Potential Benefits of the FDA clinical protocol template in the clinical-trial-protocol skill (Anthropic's anthropics/healthcare repository). The template says payment to participants, whether as an inducement to participate or as compensation for time and inconvenience, is not considered a "benefit." Provision of incidental care is excluded as well.

Instead, 2.3.2 asks for any physical, psychological, social, legal or other potential benefits that result from participating in the study, either to individual participants or to society in general. He should address both immediate potential benefits and long-range potential benefits, drawing on clinical or nonclinical studies.